**Five mistaken beliefs about unattended Claude agents**

**"Claude Opus 4.6 will always pause before anything risky."** Unguided, Claude Opus 4.6 might force-push, delete files or post to an external service. Confirmation before such actions is something a developer requests in the prompt.

**"If a hook blocks progress, skipping it is reasonable."** Anthropic's autonomy-and-safety sample prompt for Claude Opus 4.6 says otherwise: destructive actions are not to serve as a shortcut around obstacles. It names two examples, bypassing safety checks with something like `--no-verify` and throwing away unfamiliar files, which may be in-progress work.

**"Tests can wait until the features exist."** For work that spans multiple context windows, ask Claude to create tests before starting and to track them in a structured file such as `tests.json`. The payoff is a better ability to iterate over the long term. A reminder protects them: "It is unacceptable to remove or edit tests because this could lead to missing or buggy functionality."

**"A person will look at the interface, so Claude needs no way to check it."** The longer an autonomous task runs, the more Claude must confirm correctness with no continuous human feedback. For UI work, helpful options are the computer use tool, the browser use tool or a browser automation MCP server.

**"Encouraging Claude to use all of its context needs no caveat."** Anthropic's sample prompt for very long tasks does encourage spending the entire output context on the job, and it attaches one condition: do not run out of context while significant work is uncommitted. The same prompt suggests planning the work clearly and proceeding systematically until the task is finished.